**Q: I'm new to open source and would like to contribute an example to the Anthropic Python SDK. What should it look like?**

In the anthropic-sdk-python repository, each example is a runnable script under `examples/` that works against a real backend. The repository's CLAUDE.md sets four rules for one:

- Use current model IDs.
- Read configuration from the environment.
- Stay on public API, which in this SDK means names importable without an underscore.
- Leave out debug prints and workarounds.

The `examples/` directory is hand-written, so the generator that produces most of the SDK from the OpenAPI spec never touches your script.